**Q: Which parts of Medgate's stack did the Claude Code pilot touch?**

Anthropic's case study names three technology areas in which Medgate's three-month Claude Code pilot delivered results. The first was analytics platforms that process patient interactions. The second was backend systems. The third was complex integrations with external healthcare systems. Medgate is a telemedicine provider that connects 2.5 million patients to doctors remotely across Switzerland and Germany, and integrations with healthcare systems are one of the ways it does so, along with mobile apps and phone consultations. The pilot involved four teams and approximately 15 engineers, working with the consulting firm OWT.